**What a version number of `@anthropic-ai/sdk` tells you**

The Anthropic TypeScript SDK, published on npm as `@anthropic-ai/sdk`, generally follows Semantic Versioning (SemVer), the convention that numbers a release with major, minor and patch parts. In this package, the major part and the minor part each carry a meaning that a TypeScript developer should know.

*The major number selects the API version.* No request reaches the Claude API without an API version attached to it. The SDK picks that version for you: it uses the one that was current at the moment its major version was released. Release 1.0.0 is the earliest that uses API version `2026-10-21`. It follows that the way to adopt a newer API version is to install a newer major version of the package.

*The minor number is mostly, but not strictly, compatible.* Backward compatibility is treated seriously so that an upgrade goes smoothly. Three kinds of backward-incompatible change may nevertheless ship in a minor release:

1. A change that affects static types alone and doesn't break runtime behavior.
2. A change to library internals that are technically public but were neither intended nor documented for outside use.
3. A change that isn't expected to have an impact on the vast majority of users in practice.

Consider two upgrades side by side. In the first, a project moves between minor releases of the same major version. Its API version stays where it was, yet its type annotations or its use of an undocumented internal might need attention. In the second, a project on a release older than 1.0.0 installs 1.0.0, and its requests begin to use `2026-10-21`.